A good Agent Skill for Claude has three qualities: it is concise, it is well-structured, and it has been tested with real usage. An Agent Skill packages instructions in a `SKILL.md` file, along with any additional files that Claude reads when it needs them. The three qualities serve two outcomes. Claude has to be able to discover the Skill, and Claude has to be able to use it effectively once it has been found.